A wider review is the extra step that separates breaking or fundamental spec changes from additive ones when they come out of the Model Context Protocol's Progressive Disclosure Working Group (WG). Both kinds begin with WG consensus and then go to the Core Maintainers for approval. For an additive change that approval completes the requirements, whereas a breaking or fundamental change must also undergo the wider review.